**In the TypeScript Agent SDK, how do I group a Bash command under the subagent that launched it? And what if the parent isn't in my list?**

Use `parent_task_id` on `SDKTaskStartedMessage`, which requires Agent SDK v0.3.292 or later. It contains the `task_id` of the launching subagent, and Claude Code sets it on subagent, Bash and Monitor tasks. The field is missing in three situations:

- The main thread started the task.
- Claude Code has stopped tracking the parent task.
- A teammate, or an agent inside a workflow, started the task.

An unfamiliar ID is possible, because the parent may be a foreground task or one that has already ended. When you don't recognize the ID, handle the task as having no parent.